Every database at a mid-sized architecture firm is locked with keys kept in Google Cloud KMS, and the operations engineer likes having one place to cut access. The firm's new drawing-notes assistant runs on Claude, and she wants the same off switch for that data.

Claude Platform offers this as a customer-managed key (CMEK). Anthropic encrypts the firm's data using a key that stays in the firm's own key management service. Three services are supported: AWS KMS, Google Cloud KMS and Azure Key Vault. If she disables the key, Anthropic loses the ability to decrypt the data that the key protects within about an hour.

She attaches the key in the Claude Console to each workspace that uses it, and attaching is permanent. The organization first needs access through Enterprise Frontier Safeguards (in beta) or Enterprise Data Controls.